Claude Tag, which brings Claude into Slack when a user tags it in a thread, handles several everyday team needs. It drafts responses to messages, summarizes lengthy threads and breaks down complex discussions without the user leaving Slack. For meeting preparation, it pulls together relevant conversations and shared documents from the workspace. It helps someone onboarding to a new team understand ongoing projects by reviewing channel history. During a conversation, it gives quick answers about industry trends, technical concepts or company information.